In a streamed Claude API response, thinking text sent ahead of the answer can delay the moment a user sees the reply begin. An interface that never shows Claude's reasoning can skip that text, which lets the answer start sooner. The developer still pays for all of Claude's thinking, so this is a gain in streaming speed and not a discount. The way to get it is the `"omitted"` value of the thinking `display` setting.